**I believe the literal path object works in srt's four filesystem lists but not for credential files. Have I got that right?**

Yes. Anthropic Sandbox Runtime (srt) accepts the `{ "path": ..., "literal": true }` form, which names one path and is never read as a pattern, in `denyRead`, `allowRead`, `allowWrite` and `denyWrite`. The `credentials.files` setting does not take it.

The shape is checked strictly as well. An object that lacks `"literal": true` is rejected, and so is one that carries any other key. A valid use looks like this:

```json
{
  "filesystem": {
    "denyWrite": [{ "path": "/work/*.env", "literal": true }]
  }
}
```